`vault_credential.refresh_failed` is a Claude Managed Agents webhook event type that reports a failed refresh of a vault credential. The affected credential is identified by `data.vault_credential_id`. A Python handler can pass that ID to its own alerting function, here `alert_oncall`, once the beta SDK method `client.beta.webhooks.unwrap()` has returned the verified `event`:

```python
data = event.data
match data.type:
    case "vault_credential.refresh_failed":
        alert_oncall(data.vault_credential_id)
```

The endpoint receives this type only if it is subscribed to it.